**Thumbs up/down and support: escalating a Claude vision error**

The thumbs up/down control in claude.ai and the support team at https://support.claude.com/ are the last step for an image interpretation that seems wrong. Two steps come first. Confirm that the image is clear, high-quality, and correctly oriented. Then try prompt engineering techniques to improve the result. If the problem persists after both, on Claude Opus 5.6 or any other Claude model, flag the output or contact support.